A Remote Control session in Claude Code that isn't given an explicit name receives a generated one such as `myhost-graceful-unicorn`, where the first part is the machine's hostname. Two options replace that leading part. The CLI flag `--remote-control-session-name-prefix` changes it for one invocation, and the environment variable `CLAUDE_REMOTE_CONTROL_SESSION_NAME_PREFIX` holds the same value in the environment. In Windows PowerShell, the variable is set like this:

```powershell
$env:CLAUDE_REMOTE_CONTROL_SESSION_NAME_PREFIX = "buildbox"
claude
```